**Questions and answers about the Tomba MCP Server**

*What is the Tomba MCP Server?*
It is a plugin found in the Claude marketplace. The listing sums it up as an "MCP server for Tomba email finder and verification API."

*Which jobs is it intended to support?*
Its listing names lead generation, email verification, and contact enrichment. The server is meant to help users bring Tomba's capabilities to those three tasks.

*Does it supply anything besides tools?*
Yes. Along with tools, the listing says that the server offers resources and prompts. It does not name the individual resources or prompts.

*How many tools does it list, and what are they called?*
There are eleven. In the order shown on the listing, they are:

1. `domain_search`
2. `email_finder`
3. `email_verifier`
4. `email_enrichment`
5. `author_finder`
6. `linkedin_finder`
7. `phone_finder`
8. `phone_validator`
9. `email_count`
10. `similar_finder`
11. `technology_finder`

*Are all of the tools named after email?*
No. Four names start with `email_`, two start with `phone_`, and the remaining five refer to domains, authors, LinkedIn, similarity, and technology.

*Does the listing assign particular tools to particular jobs?*
It does not. The three intended uses and the eleven tool names are presented separately, although `email_verifier` and `email_enrichment` share wording with email verification and contact enrichment.